To work out whether an Anthropic employee's view of some data would be recorded by Access Transparency on Claude Platform, ask three questions. Is it a prompt or response from the Claude Messages API or a Claude Code session? Is the API or feature eligible for zero data retention (ZDR)? Does the Surface eligibility table list the product or platform as covered? Data that passes all three, and falls under none of the feature's exclusions, is what Access Transparency calls covered content.